Half an hour is what a solo developer has budgeted to move his astronomy observation planner, written in Python, from Claude Fable 5.1 to Claude Fable 5.2. The first edit does take seconds, since only the model ID string changes:

```python
model = "claude-fable-5-1"  # Before
model = "claude-fable-5-2"  # After
```

The migration isn't finished there, and five reviews remain. If his code assembles `messages` itself, he tests whether it edits earlier turns. If a router or fallback moves conversations between models, he checks which switches keep the reasoning, because most models can't read Claude Fable 5.2's thinking blocks. Computer use moves from `computer_20251124` to `computer_toolset_20260801`, except on Amazon Bedrock. An advisor tool paired with a Claude Fable 5.2 executor needs its `model` set to `claude-fable-5-2` or `claude-mythos-5-2`. Finally, he reruns his evals with an effort sweep starting at the default, `high`.